A 400 from the Claude API that starts with a block position like `messages.1.content.0` and says thinking blocks in the latest assistant message "cannot be modified" and "must remain as they were in the original response" points to resent `thinking` or `redacted_thinking` blocks that differ from what the API returned. Had the message said that a block is bound to a different conversation, the cause would be the prefix check. Here it is the modified-thinking failure, which `prefix_mismatch_behavior` might leave in place.